Drone photographers check conditions before a shoot, and most just name a city without mentioning degrees. The developer of their booking assistant wants Claude to see that a lookup with no temperature scale is a normal call.

An `input_examples` array does that. It lives inside a tool definition in the Messages API `tools` parameter and holds example input objects. Omitting a parameter from one entry demonstrates that it is optional. This Python tool definition requires only `location`:

```python
{
    "name": "get_weather",
    "description": "Get the current weather in a given location",
    "input_schema": {
        "type": "object",
        "properties": {
            "location": {"type": "string"},
            "unit": {"type": "string", "enum": ["celsius", "fahrenheit"]},
        },
        "required": ["location"],
    },
    "input_examples": [
        {"location": "San Francisco, CA", "unit": "fahrenheit"},
        {"location": "Tokyo, Japan", "unit": "celsius"},
        {"location": "New York, NY"},
    ],
}
```

The first two entries cover both `unit` values. The New York entry leaves `unit` out and is still valid, because `required` lists `location` alone. An entry lacking `location` would break the schema, which every example has to satisfy.